**Feature parity between hosted and self-hosted Claude Managed Agents**

Feature parity is something to verify, not assume, when an application leaves Anthropic's hosted Managed Agents service for a self-hosted server. The API is the same, but some features need a server setting first, some hosted examples need a change, and some features differ. Web tools, for instance, must be turned on before agents can search or fetch, and outcomes aren't available at all. Read the documented differences from the hosted service before you move existing code.